Amara has inherited a Claude Code plugin from a colleague who moved to another team. It contains several bash scripts that fire on session events, and she wants a quick review of their quality before she changes anything.

Those scripts are command hooks, which execute bash commands when a Claude Code event occurs. The hook-development skill in Anthropic's plugin-dev toolkit offers `hook-linter.sh` for this job. Found in the skill's `scripts/` directory, it checks hook scripts for common issues and best practices.

It differs from its two neighbors in what it examines. `validate-hook-schema.sh` looks at the structure and syntax of hooks.json, and `test-hook.sh` runs hooks with sample input. Amara's question is about the script code itself, so the linter is the one she needs.